"The price went up, but who was buying?" A graduate student studying trader behavior kept running into that gap. A rising line could come from accounts with long winning records or from accounts that usually lose, and the chart looked identical either way.

Coinversa Pulse, a plugin for Claude, is built around this distinction. According to its marketplace listing, it tracks every Hyperliquid wallet and sorts traders into groups by their track record. The groups run from smart money and whales at one end to what the listing calls "exit liquidity" at the other. The purpose, as Coinversa states it, is to let a user see who is positioned where, not just the price. Once the plugin is connected, the student can ask Claude how a particular group is positioned in a market.